Showing a plant's biggest improvements and deteriorations requires a record of earlier production days, and an old report page is never accepted as that record. In Anthropic's Claude for Manufacturing plugin, two origins are allowed. Stored day records arrive from `morning-plant-pulse` when the report is produced inside Chain 3, the overnight run. In a standalone run, only the earlier days that the available exports cover are used, and the report states that basis. These rules belong to the week-over-week movers step of the `daily-production-report` skill.